Finding an earlier deck and reusing its content, putting a workspace in order, setting up a share link and tracking engagement are tasks that a user can do from Claude with one presentation plugin. Its listing in the Claude marketplace states them in a single sentence: "Search your decks and reuse their content, organize your workspace, set up share links, and track engagement." That plugin is Pitch.